Olu, a freelance web developer, keeps a text file of reminders that he pastes into his coding assistant each morning. Half of it is his own rules, like how components should be named. The other half is discoveries, like the odd command that builds a client's site.

Claude Code has a place for each half. It uses two complementary memory systems for persistence across sessions, and they differ in who does the writing. CLAUDE.md files are written by the user, so Olu's naming rules go there. Auto memory is written by the model, and it holds learnings such as build commands that Claude records itself.

Alongside those two, Claude Code employs compaction, which distills a long conversation into a summary so that work can continue. Compaction deals with a session that runs long, while CLAUDE.md and auto memory carry information from one session to another.